**How can my server tell that a webhook call really came from Zoom, and what happens in the Zoom plugin's sample if the headers aren't there?**

Signature verification confirms that a request actually comes from Zoom. It depends on two request headers: `x-zm-signature`, which carries the HMAC signature, and `x-zm-request-timestamp`. The `verifySignature` function in the Zoom plugin's webhook server example, from Anthropic's knowledge-work-plugins repository, reads both headers first and returns false if either one is missing:

```javascript
const signature = req.headers['x-zm-signature'];
const timestamp = req.headers['x-zm-request-timestamp'];

if (!signature || !timestamp) {
  console.error('Missing signature headers');
  return false;
}
```

When `verifySignature` returns false, the example's `/webhook` handler responds with 401 "Unauthorized".